**Tasks that suit Claude agents**

Claude agents excel at complex, knowledge-intensive, high-value work where mistakes will not cause major damage. Writing code fits well: it takes significant expertise, yet errors can be caught and fixed without catastrophic consequences. Agents should not be used for high-stakes decisions in which an error could have serious economic or safety impacts.